**Does a Claude Managed Agents session budget only count tokens? My agent does a lot of web research and runs for hours.**

Tokens are one of three components. The budget is measured against the session's list cost, which adds up:

- model tokens, at the list price of each model that served them
- web searches, at $10 per 1,000
- session running time, at $0.08/hour

For example, 300 searches contribute $3.00 and ten hours of running time contribute $0.80, on top of the token charges.

List cost is also distinct from your contracted price. An organization with negotiated discounts still sees the session hit its cap when the list-price total gets there, and the billed spend may be lower than that figure.